**Q: For tool approvals in Claude Managed Agents, it's just "allow" or "ask", right? And I figured the tools I write myself sit outside that system.**

Both assumptions are off. Claude Managed Agents has three permission policy types: `always_allow`, `always_ask` and `auto`. The third, `auto`, has three possible outcomes, so code that handles it shouldn't be written as a simple yes/no branch.

Policies are configurable per tool, which means one tool can use `always_ask` while another uses `always_allow`. Custom tools, the ones you define yourself, are covered by permission policies too.

On the event side, the two fields tied to this feature are `evaluated_permission` and `evaluation`. Look for those names when you handle permission-related events.